Qonto MCP, the connection behind the Qonto plugin in the Claude marketplace, has tools for requests in a user's Qonto business account. They include:

```
approve_request
decline_request
create_card_request
create_multi_transfer_request
```

Going by their names, two of these tools create requests and two approve or decline them. The listing also says that Claude can handle team expense requests once the account is connected.